**Tool results from workers reject `url`**

The `url` source type is off limits in tool results that a worker sends to a self-hosted Claude Managed Agents server. Workers are the processes you deploy for a `self_hosted` environment, where they poll for work. If a worker's result refers to an image or a document through a `url` source, the server answers with a `400` error, so worker code has to return that content without one.